**Q: I'm starting my first project against the Claude API. Is an API key the only way to authenticate?**

A key is one of four options. Each Claude API request carries a credential identifying the caller, which could be you personally or a service account in your organization. If your account and organization live in the Claude Console (`platform.claude.com`), pick the method according to where the code will run:

- **CLI sign-in** suits work on your own computer.
- **Workload Identity Federation** suits CI, or a server or cluster that has an identity provider.
- **App Attest** suits an iOS or macOS app.
- **A Developer API key** suits a server without an identity provider, or a tool that asks you for a key.

These four cover calling Claude, such as sending a message. Managing an organization uses Admin API keys and tokens.